**Telling an agent roughly how many tokens the whole job should take**

Consider a research agent expected to work through many steps before it finishes. Its developer would like Claude to regulate itself across that entire run. Claude Platform supports this by letting the developer supply a token budget that spans the full agentic loop and serves as advice to the model. The feature, intended for long agentic tasks, is called task budgets.